"Which account is this thing even using?" A developer on a podcast-advertising marketplace asks this after a job lists resources from a workspace she didn't intend. She has started printing environment variables one at a time, but the `ant` CLI for Claude Platform can report its own choice:

```bash
ant auth status
```

The output names the credential source that the CLI selected, which is one of five: the API key environment variable, an OAuth sign-in, federation, Google Cloud, or a profile. It also gives the active profile, the workspace that the active token is scoped to, and the configuration directory paths. The rows marked `(active)` show which credential and workspace won, and that is what she needs for diagnosing a wrong pick. The command isn't a health check, so its exit status shouldn't be scripted against.